A Claude Code plugin author who wants to move from basic hooks to advanced ones can consult `references/migration.md`. Someone looking for common hook patterns will find 8+ of them in `references/patterns.md`, and advanced use cases and techniques are collected in `references/advanced.md`. These three reference files belong to the hook-development skill of the plugin-dev plugin in the anthropics/claude-plugins-official repository.